**Shaping a tool surface for internal services**

Suppose a team wants an agent in Claude Managed Agents (beta, header `managed-agents-2026-04-01`) to work with an internal code host and database. Custom tools are one way to expose them. They play the role that user-defined client tools play in the Messages API: the developer specifies the available operations and their return values, while Claude determines when to call them and how.

Since Claude makes the selection, the set of operations should be easy to choose from. Related operations belong in one tool. Rather than defining `create_pr`, `review_pr` and `merge_pr` separately, the team defines one tool with an `action` parameter:

```json
{
  "type": "custom",
  "name": "repo_pr",
  "description": "Manage pull requests on the internal code host. Use it to create, review or merge a pull request, and do not use it for issues. The action parameter selects the operation. Each call performs one action.",
  "input_schema": {
    "type": "object",
    "properties": {
      "action": {"type": "string", "description": "create, review or merge"}
    },
    "required": ["action"]
  }
}
```

Fewer tools with broader capability reduce ambiguity and give Claude a surface that is easier to navigate. Because this agent spans two resources, the names lead with the resource: `repo_pr` sits beside `db_query`.

Where the tools run depends on the deployment. When sessions use a self-hosted sandbox, the environment worker can serve custom tools from the sandbox. If the database already has an MCP server inside the team's network, one of those tools can wrap it.